Searches in Anthropic's beta Managed Agents API begin at the runner's working directory unless a call names another directory root. This default holds both for matching paths against a glob pattern with the `glob` tool and for matching file contents against a regular expression with the `grep` tool. In the `agent_toolset_20260401` toolset, each of the two tools takes the alternative root in an optional field called `path`, as this `grep` input shows.

```json
{
  "pattern": "TODO",
  "path": "src"
}
```